**Our monitoring shows `tunnel-client` holding connections open for ages, not one per tool call. Is something stuck? This is a Claude Enterprise MCP tunnel.**

Nothing is stuck; long-lived connections are how it works. In the Claude Enterprise MCP tunnel stack, `tunnel-client` is the tunnel client, and at runtime it keeps connections open to two hosts on 443 TCP: `elm.relay.anthropic.com` and `maple.relay.anthropic.com`. It uses WebSocket, and every call shares the connection, so you won't see a fresh connection appear for each call. That sharing matters if a forward proxy sits in the path: closing one of these connections ends the calls on it, so ask for no time or size limit on them.